**Q: Why do load testing projects drag on so long?**

Anthropic's claude.com article "Optimize code performance quickly," dated October 6, 2025, points to both the setup and the repeated cycle. In load testing and benchmarking, developers simulate traffic to establish performance baselines, implement improvements, and then measure how throughput and latency change under simulated production load. For the results to be accurate, the article says, the work needs sophisticated environment setup and realistic data generation. Each round means implementing changes, deploying them to test environments and collecting metrics, and the article says this cycle extends optimization projects across multiple sprint cycles.